**Lecture notes: direction of travel explains the Go SDK's tool-use types**

Students writing their first manual tool loop against the Claude Messages API often mix up similarly named types in the Anthropic Go SDK. Sorting each type by the direction in which it moves removes most of the confusion.

| Direction | Type | Role |
|---|---|---|
| Received | `Message` | The whole response |
| Received | `ContentBlockUnion` | One item of `resp.Content` |
| Sent | `anthropic.MessageParam` | One entry in the history slice |
| Sent | `anthropic.ContentBlockParamUnion` | One outgoing block, such as a tool result |
| Sent | `anthropic.ToolParam` | A custom tool definition |

**Sent values are constructed.** A tool definition is a struct literal whose schema properties are plain maps, with no struct tags involved:

```go
addTool := anthropic.ToolParam{
    Name:        "add",
    Description: anthropic.String("Add two integers"),
    InputSchema: anthropic.ToolInputSchemaParam{
        Properties: map[string]any{
            "a": map[string]any{"type": "integer"},
            "b": map[string]any{"type": "integer"},
        },
    },
}
```

A tool result comes from a helper, `anthropic.NewToolResultBlock(block.ID, result, false)`. The arguments are the `tool_use_id`, the content and the `isError` flag, which is `false` for success. The results of one response are gathered in a `[]anthropic.ContentBlockParamUnion` and spread into one user message with `anthropic.NewUserMessage(toolResults...)`.

**Received values are inspected.** `ContentBlockUnion` is a flattened struct, and `block.AsAny()` yields the concrete variant. An `anthropic.TextBlock` exposes the reply in `.Text`, while an `anthropic.ToolUseBlock` is a tool call.

**One value crosses over.** Claude's reply is received and must then be sent back as history. The history slice is a `[]anthropic.MessageParam`, so the response `Message` is converted first, and a single call does it:

```go
messages = append(messages, resp.ToParam())
```